**My Managed Agents session is midway through a job with slow tool calls. Can I flip on async tools now with an update?**

Not on a session that already exists. In Claude Managed Agents, `async_tools` is create-only, and it is off whenever the create request omits it. You need a new session with the setting included. In TypeScript:

```ts
const session = await client.beta.sessions.create({
  agent: agent.id,
  environment_id: environmentId,
  async_tools: { type: "enabled" },
});
```

With it enabled, the agent keeps working and can read messages while its tool calls are still running. The setting also changes how your client answers calls, so check your call-handling code against the async tools behavior before you enable it.